**Briefing: What the fhir-developer Skill Supplies**

The fhir-developer skill is a FHIR R4 API development guide within Claude for Healthcare, Anthropic's experimental plugin in the anthropics/healthcare repository. The plugin is not validated for clinical use and is not a medical device. This briefing covers the skill's lookup data, reference documents and starter script.

**Vocabulary addresses.** Among its coding system URLs, the skill gives `http://hl7.org/fhir/sid/icd-10` for ICD-10, `http://www.nlm.nih.gov/research/umls/rxnorm` for RxNorm, `http://snomed.info/sct` for SNOMED CT, and `http://loinc.org` for LOINC.

**Vital-sign codes.** Five common LOINC codes are listed. The blood pressure pair is `8480-6` (systolic) and `8462-4` (diastolic). The code `2708-6` denotes oxygen saturation (SpO2), `8310-5` denotes body temperature, and `8867-4` denotes heart rate.

**Reference documents.** Four files hold the detailed guidance. `references/bundles.md` deals with how transactions differ from batches, with atomicity and with processing order. `references/pagination.md` describes link relations and the `_count` and `_offset` parameters. `references/smart-auth.md` addresses SMART on FHIR authorization, including OAuth flows, scope syntax in v1 and v2, backend services and scope enforcement. `references/resource-examples.md` provides complete JSON structures for resources.

**Starter script.** One command generates a new project:

```bash
python scripts/setup_fhir_project.py my_fhir_api
```

The result is a FastAPI application. It arrives with models written to Pydantic v2 patterns, Patient CRUD (create, read, update, delete) endpoints, and helpers for OperationOutcome, the resource that FHIR error responses use.